An agent built on Claude Fable 5.1 spends hours porting an old inventory system to a new language. Its developer reuses a prompt written for a short chatbot, trims early turns as the history grows, and sometimes hands the conversation to another Claude model. She wonders whether the prompt suits the job and whether the earlier reasoning survives those edits.

Claude Platform addresses each question separately. For the prompt, Anthropic provides "Prompting Claude Fable 5.1", guidance specific to this model and aimed at long-horizon and agentic work, which describes the porting agent well.

For the reasoning, the relevant topic is preserved thinking. It governs when Claude Fable 5.1's thinking blocks (the parts of a response that carry the model's thinking) stay usable across model switches and across changes to the conversation. Both her trimming step and her handoff step should be checked against it.